To see what Claude is doing at this moment, a user looks at the bottom block, labelled Session. Above it sits what needs attention, and above that the Next command and its buttons. Moving further up come the modules built so far, the plan's phases, the map, the makeup of the code with how much is finished, the completed steps and, at the very top, the system and its way of being modernized. This is the layout of the live progress pane in Claude Code's code-modernization plugin.